**Q: "Write a summary" is clear enough for Claude Cowork, isn't it? Adding more seems like wasted typing.**

Anthropic's Claude Cowork Product Guide disagrees. It says "Write a summary" is ten times weaker than "Write a one-page summary for our VP of Product that leads with the recommendation and keeps the background to a single paragraph." The longer prompt states a length (one page), an audience (the VP of Product), what comes first (the recommendation), and how much room the background gets (one paragraph). The short prompt states none of these. The guide uses the comparison to illustrate its advice to be specific about output, covering format, length, audience and tone.